**Claude says "This workspace isn't set up for your Claude organization yet." We're on Enterprise Grid. What now?**

*I tried Connect Claude account and got a DM with that title. A friend at another company saw different wording for what sounds like the same thing.*

It is the same Claude Tag problem: your Claude account's organization doesn't match the one the Slack workspace is paired with. The title differs because your workspace is covered by an Enterprise Grid pairing rather than paired on its own. A separately paired workspace gets "This workspace is connected to a different Claude organization" instead. The Grid version of the DM adds an option: a Slack admin of your workspace can run `@Claude connect` to pair that one workspace with your organization.